**Tokens, dollars, capacity and latency: what each Claude Platform control governs**

Cost discussions go wrong when features that govern different quantities are treated as interchangeable. The table sorts seven of them.

| Feature | Quantity | What it does |
| :-- | :-- | :-- |
| Token counting | Tokens in a message | Reports the count before the message is sent to Claude |
| Task budget | Tokens for a full agentic loop | Tells Claude its allowance, so that it can plan and finish before running out |
| Session budget | US dollars for one session | Sets a hard spending limit, measured at public list prices |
| Explicit cache breakpoints | Cached content | Selects exactly what is cached through `cache_control` on individual content blocks |
| Message threads (Messages API) | Time to first token | Sends only the new messages on each request |
| Service tiers | Capacity | Lets a request use the organization's Priority Tier capacity |
| Linked billing (Messages API) | Who pays | Lets customers pay for the Claude usage in a product through their own Claude organization |

The two budgets deserve the closest reading. A task budget is information that Claude plans around, whereas a session budget is a hard limit on spending. In Managed Agents, a budget's amount is written in cents, so "500" means $5.

Prompt caching, which reuses a prompt prefix from a recent request, reduces processing time and cost, though the price of a cache read differs by model. Message threads target long-running agents and help most in long conversations.